**Moving through pages of Claude API models**

A request for the Claude API's model list brings back 20 items per page unless it asks for another size. Any page size from 1 up to 1000 is accepted, and the `limit` query parameter sets it. To move between pages, the caller supplies an object's ID as a cursor. Going forward to the results right after that object uses `after_id`, while stepping back to the results right before it uses `before_id`. All three parameters are optional on List Models, `GET /v1/models`.

```bash
curl "https://api.anthropic.com/v1/models?before_id=claude-opus-5-5&limit=1000" \
    -H 'anthropic-version: 2026-10-21' \
    -H "Authorization: Bearer $ANTHROPIC_API_KEY"
```